**I'm writing up my first latency search for our Claude API app. We skipped a bunch of ideas. Can I just put "not tried" next to them and move on?**

Put the reason next to it. In a measured latency search, which weighs many changes against each other on an eval, the options table has a row for every lever (candidate speed-up) considered. A row marked "not tried" carries one of eight reasons:

- doesn't apply here
- not available
- already in the baseline (the current setup)
- not asked for
- small expected gain
- above your cost limit
- out of budget
- needs an eval

Two of these sound alike but refer to different money. "Out of budget" concerns the budget for measuring, while "above your cost limit" concerns the cost limit per task.